Slack, a large North American software company, is a Claude Platform customer. In its words, "Slack's close collaboration with Anthropic has helped our Engineering and Product teams accelerate prototyping and model testing." Anthropic's enterprise page reported alongside this quotation that the average user saved 97 minutes per week through summarization and recap features.